Lena, an associate at a buyout fund, has just finished installing a set of finance plugins. She is unsure what changed, and she wonders whether she must switch something on before asking for help with a committee memo.

Once Claude for Financial Services plugins (from anthropics/financial-services) are installed, three things happen. The agents, which run named workflows end to end, appear in Cowork dispatch. The skills fire automatically when relevant, so she has nothing to call by name for them. Slash commands become available in her session, among them `/comps`, `/dcf`, `/earnings` and `/ic-memo`.

The difference between skills and commands matters for her memo. A skill is domain expertise that comes into play when the task calls for it, while a slash command is an action she triggers explicitly, as she would by typing `/ic-memo`.